A school district's technology coordinator wants the shared collection of Claude workflows to grow only through the central office. Teachers shouldn't be adding lesson-planning items to it, and she doesn't want a queue of requests to handle either.

The "Off" option of Claude's Publishing setting matches that goal. Publishing controls whether users can submit skills (packaged workflows) and plugins to the organization's library on Team and Enterprise plans. An owner goes to Organization settings > Plugins & skills, selects the "Policy" tab, and chooses "Off" under "Publishing".

After that, users don't see the "Publish to org" button. Owners are not locked out: they can still add skills and plugins to the organization directly, so the central office keeps supplying the district's approved items.